# Dependency register: recording beta and research preview features

Teams often keep a register of the pre-release features that their code relies on. Here are sample entries for Claude Platform, each with its status when it was announced in October 2026.

**Entry 1: member instructions (Compliance API, beta, October 15).** Limited to Claude Enterprise organizations. `GET /v1/compliance/organizations/{org_uuid}/user_preferences` provides what members saved under **Instructions for Claude** in claude.ai and **Global instructions** in Cowork. Credential: the existing Compliance Access Key with the `read:compliance_user_data` scope. Later change: from January 5, 2027, the endpoint withheld some members' saved instructions, making those members appear to have none.

**Entry 2: unified chats (Compliance API, beta, October 8).** The chat endpoints also return chats from the unified Claude experience, again for Claude Enterprise organizations and with the existing key.

**Entry 3: Word downloads (Compliance API, beta, October 8).** Claude Docs documents can be downloaded as Word files.

**Entry 4: browser and computer use classes (beta, October 7).** Introduced in Python SDK 1.12.0 and TypeScript SDK 0.132.0. The team owns a subclass with one method per tool, written against its own browser or desktop automation. The SDK owns the tool loop and runs the approval callback along with the browser's URL and file policies.

**Entry 5: fast mode (October 15).** Claude Opus 5 and Claude Opus 4.8 remained in research preview, so their fast mode requests had to keep the `fast-mode-2026-02-01` beta header. Claude Opus 5.5 can be struck from this entry: the header became unnecessary for it, although sending it still works.